**Picking up edited skills and previewing files**

While authoring a skill, Elias relaunches his TypeScript Agent SDK app after every edit. His app also needs a pane that shows a file's contents.

The `Query` object returned by `query()` has three reload methods: `reloadSkills()`, `reloadOutputStyles()` and `reloadPlugins(options?: { holdOnCacheImpact?: boolean; addPlugins?: SdkPluginConfig[] })`. Only the plugin method takes options.

It has two file methods as well. `readFile(path, options?)` accepts `maxBytes` as a number and `encoding` as `'utf-8'` or `'base64'`. It can resolve to `null`, so Elias checks the result before using it. `seedReadState(path, mtime)` takes a string path and a numeric `mtime` and returns `Promise<void>`.

```typescript
// q is the Query object
await q.reloadSkills();

const file = await q.readFile("notes.md", {
  maxBytes: 4096,
  encoding: "utf-8",
});
if (file !== null) console.log(file);
```